**Q: The optimistic, middle and pessimistic cases in the initiating-coverage skill look alike to me at first glance. What actually differs between them, and how are they tied together?**

Each scenario template in Task 5 (Report Assembly) of the initiating-coverage skill, from the equity-research plugin in anthropics/financial-services, has a distinguishing element. The bull (optimistic) case lists the catalysts required, each with its expected timing as a date or quarter. The bear (downside) case lists downside triggers, each with a likelihood percentage. The base case explains why it is the most likely scenario and uses a weighted-average target.

A Scenario Comparison follows the three cases. It includes a comparison table of key metrics, an analysis of probability-weighted outcomes, a risk/reward assessment and a path dependency discussion.